Home gardeners describe sick plants to a diagnosis app that begins on Claude Haiku 5.5, steps up to Claude Sonnet 5.5, and reserves a third model for stubborn cases. The developer wants that last model to see all the reasoning so far and has Claude Fable 5.1 in mind.

Claude Fable 5.1 is a poor match under preserved thinking, the feature that decides which returned thinking blocks (earlier reasoning) a model can use. Blocks from Claude Sonnet 5.5 are read by Claude Fable 5.2, Mythos 5.2, Opus 5.6, Opus 5.5, Sonnet 5.6, and Sonnet 5.5, but not by Fable 5.1, Mythos 5.1, or Haiku 5.5. Blocks from Claude Haiku 5.5 are read by those same six models plus Haiku 5.5 itself, again excluding Fable 5.1 and Mythos 5.1.

Claude Opus 5.5 or Claude Fable 5.2 reads both sets. Stepping back down to Haiku 5.5 drops the Sonnet 5.5 blocks.